**Recognizing a Plugins API ID by how it starts**

An ID such as `pluginver_01K9wPcHd4Rm2Tx8Vq6Ln3Sb` names a Plugin version, and in the sample Create Plugin response (`POST /v1/organizations/plugins`) that form fills `served_version_id` and `latest_version_id`. The value `plugin_01JyHfbRkZvD1gW7oTqXc3Ne` is the Plugin's own `id`. A string like `marketplace_01HxQ3v9KpZ2mTn8RwLc4Ys7` identifies the plugin marketplace, in `marketplace_id`. The member who created the Plugin appears as `user_01WxYzAbCdEfGhJkMnPqRsTu`, the `user_id` inside `created_by`. These IDs come from the Plugins API for Claude Enterprise, which is not open to Claude Platform (Claude Console) organizations or organizations with HIPAA readiness enabled.